**My workflow never had more than about 50 agents going at a time, yet the run errored out after roughly a thousand had been launched. Self-hosted Claude Managed Agents. What limit did I hit?**

That pattern points to `workflows.max_agents_per_run` (`CMA_WORKFLOWS__MAX_AGENTS_PER_RUN`). It counts every agent that a dynamic workflow run starts in total, however few are active together. The default is `1000`, and a run that requests more than the limit ends in an error.

How far you can raise it depends on the server's store:

| `store.backend` | Maximum |
| --- | --- |
| `postgres` | `10000` |
| `memory` | `2000` |

The minimum is `1`. Concurrency has its own setting, `workflows.max_live_threads_per_run`, and at that limit extra agents wait.